The Development Partner Program is the exception to Anthropic's rule on model training for commercial products. By default, Anthropic does not use the data shared through commercial products, such as Claude for Work (Team or Enterprise plan) and the Anthropic API, to train its models. That changes only when a customer chooses to participate in the program. The rule concerns commercial products; consumer products such as Claude Free, Pro and Max are covered separately.